A wound-care photo app has a homemade compliance check: call each Claude API capability once, and mark it safe for patient data if no error comes back. Two of the capabilities that passed are still in beta.

The check proves nothing, because a request that succeeds isn't proof of coverage. Under HIPAA readiness, Anthropic's arrangement for protected health information (PHI), features in beta are generally not covered by the Business Associate Agreement (BAA). The exception is a beta feature explicitly listed as eligible in Anthropic's data retention feature eligibility table.

The developer should look up both beta features in that table, and check the HIPAA Implementation Guide and the signed BAA, which is the official source of truth for coverage, before any wound photos go through them. The app's list of exclusions needs one more line too: flagged content and legal holds fall outside what HIPAA readiness covers.